**Four Compliance API activity types: project tags, project views, public sector identity and plugin CLI policy**

`claude_project_tags_updated` records a change to the tags on a Claude project: a value was set or changed for some tag keys, or removed for others. `claude_project_viewed` records that a Claude project was viewed. `claude_pubsec_identity_configured` records an update to the SAML identity provider (IdP) configuration of a public sector organization. `cli_plugin_exec_policy_updated` records an admin setting or clearing the per-op permission ceiling for a plugin CLI. All four are values of `activity_types[]` on `GET /v1/compliance/activities`.